The Deprecated registry of the Model Context Protocol (MCP), kept at `docs/specification/draft/deprecated.mdx`, is the single list of every specification feature in a Deprecated or Removed state. A deprecated feature appears there with four details: its deprecation SEP (Specification Enhancement Proposal), the revision in which it became Deprecated, its migration path, and its earliest removal.